**Decision guide: should you keep going with your startup idea?**

The Idea stage chapter of Anthropic's Founder's Playbook, a guide to building an AI-native startup, includes several checks a founder can use while deciding whether an idea is worth building.

**You have just completed five more customer interviews.** Direct Claude Cowork, the Claude workspace that produces analysis from your files, to turn your notes into a list of evidence supporting your hypothesis and a list of evidence challenging it. The playbook repeats this exercise after every five interviews. If the supporting list is significantly longer, ask Claude whether the data really shows that asymmetry or whether it reflects what you were hoping to find.

**Validation is done and you have a solution concept.** Test whether the design addresses the problem that validation revealed and not the one you assumed going in. The playbook calls this a reality checkpoint. Use Claude to probe the gaps, the alternatives, and what would have to be true for the solution to work at scale.

**The concept has been stress-tested.** Interviews so far established that the problem is real, and a prototype asks potential users to engage with the solution itself. In the playbook's view, people reacting to something they can touch reveal things that a dozen problem-solution discovery interviews couldn't. Define the single core interaction your solution depends on, and direct Claude Code, the agentic coding environment, to build only that.

**The prototype is ready.** Put it in front of five people from your validated target profile and ask them to try it out. What you learn in those five conversations decides between two outcomes: you keep building, or you go back to the drawing board.